**etoro's 2026 plan: a company profile**

etoro is a multi-asset social trading and investing platform that millions of people use across 75 countries. A single etoro account gives a customer access to trading, investing, wealth management, and neo-banking. Anthropic's customer case study of etoro classifies it as a large financial services company in EMEA and lists Claude Code as the product it uses.

The company's roadmap for 2026 had four parts: a rebuilt mobile app, a pro desktop platform for active traders, an App Store open to outside developers, and a new brand carried across the world. Each part had to function across all four business lines and hold up to regulators in multiple markets. Founder and CEO Yoni Assia described the goal this way: "The ambition is not to build a trading app with AI added to it. It is to build an intelligent financial ecosystem where people can access the tools and capabilities they need in one place."

Time was the obstacle. The case study says the plan would have taken years on a conventional schedule, since the original app represented roughly 500 years of engineering work and a rebrand at that scale typically takes well over a year. etoro had built its business on arriving early, with social investing and crypto as examples, and a multi-year build would have made it late to AI.

In 2026 the company rebuilt the mobile app and built the desktop platform largely with Claude. According to the case study, it then extended the same way of working to its internal agents and to its brand.